The earlier access token, meaning the one that a refresh has just replaced, does not keep working for a Linked billing customer (Claude Platform OAuth, beta). Within a few minutes of the refresh, a Claude API request that carries it gets a `401`. A client in a sandbox can then read the credentials file again and send the request with the new token. With the Anthropic TypeScript or C# SDK on its own, that one request fails instead. Your app sends it once more, and the next request uses the new token.